**I've got a Managed Agents session already running. I assume I can update it to use async tools now, and then enable it separately for each subagent?**

Neither step works that way. In Claude Managed Agents (beta, header `managed-agents-2026-04-01`), `async_tools` is the setting that lets an agent keep working while tool calls run, and it is fixed at session creation. You can't change it on a session that already exists, so create a new session with `async_tools` set to `{"type": "enabled"}`.

Separate switches for subagents aren't needed either. The one session setting applies to the primary thread, to subagents, and to the threads of workflow runs. What each predefined agent listed for subagents or workflows does need is a model that supports async tools.